When response time is tight and request counts are high, Claude Platform has a model designed for that combination. Its pricing starts from $0.10 for a million input tokens and from $0.50 for a million output tokens, the lowest starting figures among the four current models. It is also the fastest of them. Developers with these high-volume, latency-sensitive workloads use Claude Haiku 5.5, passing `claude-haiku-5-5` as the model ID.